**I haven't changed anything in my Claude app yet; I just ran `/claude-api build-eval` to get a starting score. Should I add an empty `change.md` and `change.patch` so the setup is complete?**

Skip them. An eval with only a `baseline` variant is complete once the runner has written its two outputs: `results.jsonl` (per-case scores, perf and tags) and the `traces/` directory (per-case transcripts).

`change.md`, `change.patch` and the before/after snapshot pairs describe an edit, so they apply to non-baseline variants only. They start to matter when a `v1/` directory appears, whether you create it yourself or `/claude-api hillclimb` does. From then on, watch for them: leaving them out produces no error, only a report with an empty Harness Changes panel.